A commercial bakery runs its recipe-costing tool on a single Linux machine in the back office. The lone developer wants production planners to ask Claude about ingredient costs, and he wonders whether he must first build a Kubernetes cluster.

He doesn't need one. An MCP tunnel in Claude Enterprise connects a private Model Context Protocol (MCP) server to claude.ai, and its stack of containers from Anthropic's published images can run on a Linux host. Docker Compose is the setup path for that case, while Helm covers Kubernetes. The bakery needs the Enterprise plan and tunnel access from Anthropic first.

After an Owner creates the tunnel and its tokens in claude.ai, the developer uses the tokens to bring up the stack with Docker Compose. The Owner adds the connector, and the last step is to test a tool call. That test comes from Claude, not from a browser or `curl`.